**Why cloud tasks created in chat or Cowork fail**

If cloud tasks that members create in chat or Claude Cowork fail in a Claude Enterprise organization on the unified HIPAA configuration, check whether unified Claude is on. That combined chat and Cowork experience has to be enabled before cloud scheduling, using the Chat and Cowork unified setting under Organization settings > Capabilities. After that, an Owner opens Organization settings > Capabilities > Remote sessions and turns on Scheduled tasks, which appears as Routines in some organizations. Both steps come at least one hour after the configuration was applied.